**Checking the tools list to predict a sandbox charge**

Will a given Claude API request incur a charge for running code in Anthropic's sandbox? The answer lies in the other tools it includes. If no qualifying web tool is there, the code execution tool is billed by execution time, counted apart from tokens. If one is there, code execution calls add nothing beyond normal input and output token costs. The qualifying tools are `web_search_20260209` and `web_fetch_20260209`, along with their later versions.